Mei-Lin, a backend developer, spends some weeks in long Claude Code sessions and keeps running into the ceiling on her seat. Her manager tracks who hits their cap in a spreadsheet and asks whether a different arrangement would remove the problem.

Their company is on an older seat-based Claude Enterprise plan, recognizable by its Standard and Premium seats, and per-seat usage limits are part of that plan. The current usage-based Enterprise plan works differently. It has no per-seat usage limits and no included token allowance. The seat fee covers access only, and all usage across Claude, Claude Code, and Cowork is billed separately at standard API rates, based on what the team actually consumes. Costs then follow consumption, so admins can set spend limits for the organization and for individual users. The seat-based model cannot run past the company's next contract renewal anyway.